File names such as `_state.json`, `results.jsonl` and `summary.json` in the default `.claude/hillclimb/<flow>/` tree are an exact contract, not a suggestion, and so are the field names inside them. The tree stores the rounds of an eval hill-climbing loop, in which a Claude-powered app is changed and rescored against a fixed eval. The report generator reads this tree directly, so a runner writing into it uses the layout's names as given.